**Will rerunning a setup script wipe a channel's other settings?**

It won't. Suppose a colleague set up a Slack channel in claude.ai, and your script later sends a setup request with one setting. The Claude Tag API (a Claude Enterprise beta) changes that setting and keeps the ones you didn't send. The response contains the channel with status `200`, so the code alone looks like a first-time setup. This is how Set Up Slack Channel treats a channel that is already set up.